A robotics student wants the raw video of one particular participant in a session his lab runs, and he does not know which object to ask for it.

The Zoom plugin for Claude, in Anthropic's knowledge-work-plugins repository, maps the Zoom Video SDK for Linux level by level. Level 1 is the `IZoomVideoSDK` singleton. Level 2 branches in two: session info, an `IZoomVideoSDKSession` obtained with `getSessionInfo`, and the feature helpers. Level 3 holds the `IZoomVideoSDKUser` objects, reached from the session through `getMyself`, `getAllUsers` or `getRemoteUsers`. Level 4 is each user's `IZoomVideoSDKRawDataPipe`, obtained with `GetVideoPipe` for video or `GetSharePipe` for screen share.

His route runs down the session branch: from the SDK object to the session, from the session to the participant's user object, and from that user to `GetVideoPipe`.